**Q: What credential do the `anthropic_beta_claude_tag_*` resources need? I was going to reuse whatever my workspace resources use.**

They need an Enterprise Admin API key. These beta resources of the Anthropic Terraform provider manage Claude Tag in Slack for a Claude Enterprise organization, and the credentials that the provider's other resources accept don't apply to them.

Isolate them: give them either a separate Terraform configuration or their own provider block, pinned with `organization_id` to the Claude Enterprise organization.

If you choose a shared configuration, set `profile` in each of the other provider blocks. A `profile` in the block outranks environment variables. Without it, those blocks can pick up the Enterprise Admin API key from `ANTHROPIC_API_KEY`.